The summaries in a game studio's Slack channel never mention the team's Jira tickets, and the producer can't tell whether Claude is able to see them from there.

Claude Tag can answer that directly. A connection gives Claude access to an outside tool from a channel, such as an issue tracker (Linear, Jira, Asana) or code hosting (GitHub). To see which ones the channel has, the producer posts:

```text
@Claude what can you access from this channel?
```

If the tracker isn't among them, an admin can add the connection that the channel is missing. The check is worth running before setting up project tracking: without an issue-tracking connection, digests draw from channel history only, and code approvals need the code connection.